**Checking that a custom transcript adapter behaves correctly**

After writing code that saves Claude Agent SDK session transcripts to an external backend, you need a way to confirm it behaves as the SDK expects. Writing (`append`), reading back (`load`), and optional methods such as deleting or listing sessions each have a behavioral contract to meet. An adapter with only the two required methods can still be checked, because tests covering unimplemented optional methods are skipped without any setup. The tool for this check is the `SessionStore` conformance suite, included in the TypeScript SDK and in the Python SDK.